**The kitty keyboard protocol and Shift+Enter in Claude Code**

The kitty keyboard protocol is supported by terminals such as foot and Alacritty 0.16 or later. In these terminals, Shift+Enter inserts a newline in the Claude Code CLI with no setup, provided that Claude Code is v2.1.269 or later. Alacritty releases before 0.16 are not in this group and need `/terminal-setup` run once. Inside tmux, Shift+Enter additionally depends on tmux configuration.